**Can I control which region model requests run in?**

*Does Managed Agents have any setting for where inference happens, or is that out of my hands?*

It does. Managed Agents supports inference geography pinning through `inference_geo`, which ties model requests to a specific region. The feature is meant for residency: use it when compliance requires that model requests run in a particular region. The Claude Cookbook production tutorial published on April 8, 2026 listed geography pinning among the pieces of a production Managed Agents setup, next to MCP toolsets, vaults for per-end-user credentials, webhooks for human-in-the-loop work, and the resource lifecycle verbs.